**Spans from Claude for M365 hide MCP connector names as `mcp_tool`. Logs do the same, right?**

Diagnostic logs don't. On the add-in's diagnostic log records (the warnings and errors it sends to a custom OpenTelemetry collector), the `tool_name` attribute shows a connector tool as `mcp__<server>__<tool>`, while spans record the literal `mcp_tool`. There is one reduced form. If the collector is delivered by an administrator-managed settings document that does not select tool inputs, the `toolDetails` category, the add-in swaps the server and tool parts of each connector tool name for hashes. One tool always yields the same value, so you can still group records by tool. Those reduced records also gain a `body.length` attribute containing the length of the message.